Who owns and supports a plugin in the Claude for Legal marketplace depends on who built it. For partner-built plugins, the vendor owns three things: the code, the connector and the support channel. The vendor also does the building and the maintenance, even though users install these plugins from the marketplace just like the rest. In the anthropics/claude-for-legal repository, such vendor plugins sit under the `external_plugins/` directory.